**My understanding is that Bloomberg lets students try Skillfully's simulations ahead of campus events, not after. Do I have the timing right?**

Yes, the simulations come first. Anthropic's case study reports that major employers like Bloomberg use Skillfully, a platform of Claude-powered job simulations, for campus recruiting at HBCUs and other diverse institutions. Candidates get access to job simulations before the recruiting events. That lets students experience potential roles firsthand and receive constructive feedback. According to the case study, the result is a more inclusive, empowering experience that helps surface hidden talent which traditional resume screening might miss.